**Where did the thinking token budget go?**

*New to this codebase. It calls Claude Haiku 4.5 with `"type": "enabled"` and a `budget_tokens` number. What's the valid range on Haiku 5.5?*

There's no budget to set on Claude Haiku 5.5: `thinking: {"type": "enabled", "budget_tokens": N}` returns a 400 error. The model uses adaptive thinking, and an effort level in `output_config.effort` controls how much it thinks. Either leave `thinking` out or send it as adaptive:

```json
{
  "model": "claude-haiku-5-5",
  "max_tokens": 16000,
  "thinking": { "type": "adaptive" },
  "output_config": { "effort": "medium" },
  "messages": [{ "role": "user", "content": "..." }]
}
```

Search the codebase for `budget_tokens` and update each of those Messages API requests when you change its model ID.